Two questions come up when Ngozi reviews a junior colleague's pull request for a Zoom Phone feature. The change puts the app's secret into code that runs in the browser, and it also depends on an extra permission that was added to the Zoom app that morning.

The notes in the Zoom Phone reference of the Zoom plugin for Claude address both. The first reads: "Keep OAuth secrets server-side only." A value such as `ZOOM_CLIENT_SECRET`, which is used for OAuth token exchange, therefore belongs on the server, and Ngozi asks her colleague to move it out of the browser code.

The second note reads: "Re-authorize app after changing scopes." Scopes are the permissions that an OAuth app requests. Because a scope was added, editing the app's settings is not the last step. Ngozi adds a task to re-authorize the Zoom app before the new feature is tested.